**Three reasons the Zoom Windows Meeting SDK reports a blocked call**

High cost, high frequency and an absent host are the three causes of a blocked call among the Zoom Windows Meeting SDK's phone errors. Cost is the cause behind code 7, which is named `PhoneFailedReason_Block_High_Rate`. Frequency is the cause behind code 8, `PhoneFailedReason_Block_Too_Frequent`. A call-out that is blocked before the host joins gets code 6, `PhoneFailedReason_Block_No_Host`. The Zoom plugin's Windows troubleshooting guide, kept in anthropics/knowledge-work-plugins and based on v6.7.2.26830, gives these meanings.